Auto mode in Claude Code got a display improvement in version 2.1.296, released October 9, 2026. When auto mode's check on a tool call has no usable answer, the call is not run. Such a call now shows as a dim row labeled "Not run", where it previously appeared as a red error.